**Worked example: scoring a ticket classifier on the Claude API**

Suppose a team uses the Claude API to decide whether each support ticket should be escalated to a human. Their eval holds 200 labelled tickets, and the current prompt scores 91% accuracy. The numbers here are illustrative.

The audit begins with class balance, which is the distribution of labels across the cases. Counting shows 180 tickets labelled "escalate" and 20 labelled "do not escalate". The majority-class baseline is the score earned by always predicting the most common label, and here it is 180 out of 200, or 90%. The prompt's 91% is one point above a system that never reads the ticket. For any classification-style eval, this baseline belongs in the report next to the model scores.

Because the set contains both positives and negatives, accuracy alone is the weaker choice of metric. Precision is the share of escalated tickets that deserved escalation. Recall is the share of deserving tickets that were escalated. Specificity is the share of non-deserving tickets that were left alone. An always-escalate system here has 90% precision, 100% recall and 0% specificity, so reporting all three exposes it.

An earlier draft of the eval was worse, since it held only tickets that should be escalated. With no cases for the opposite direction, always-escalate would have scored a perfect 100%. An eval for taking an action when appropriate also needs cases where the right behaviour is to hold back, because optimising against a one-sided eval pushes the system in one direction only. Refusals, tool use and search need the same two-way coverage.